**Where in the JSON does the no-resize setting go?**

A developer assembling a base64 image block for a Claude Messages request might be tempted to put the resize setting next to `media_type` and `data`, because those describe the image. That is one level too deep. Close the `source` object first, then add the setting as a third top-level key of the block. The key is `transformations`:

```json
{"type": "image", "source": {"type": "base64", "media_type": "image/png", "data": "..."}, "transformations": {"oversized_image": "error"}}
```